**`BetaSkill` changed meaning in Python SDK 1.2.0**

`BetaSkill` became the Skill object returned by `client.beta.skills.create()`, `retrieve()` and `list()` in version 1.2.0 (2026-08-27) of the Anthropic Python SDK, replacing `SkillCreateResponse`, `SkillRetrieveResponse` and `SkillListResponse`. The name had belonged to the Beta Messages container skill reference (`skill_id`, `type`, `version`), which was renamed `BetaContainerSkill`. The request-side `BetaSkillParams` kept its name. Skill versions became `BetaSkillVersion` and `BetaDeletedSkillVersion`, replacing `Version*Response`.

```python
from anthropic.types.beta import (
    BetaContainerSkill,
    BetaDeletedSkillVersion,
    BetaSkill,
    BetaSkillVersion,
)
```